From her phone on the train, Hana approved extra spending for a long refactor running in a terminal at home. She wants to know whether that approval carries over to tomorrow's work.

It doesn't. The question she answered is Claude Code's mid-session Fable usage-credits consent prompt, which asks whether to continue on a Claude Fable model using usage credits rather than the plan's included limits. With Remote Control connected to an interactive terminal session, that prompt can be answered on the connected device, but the answer lasts only for that session. Answering on the device requires Claude Code v2.1.323 or later.

To make the choice stick, Hana should be signed in with `/login` and choose to continue on Fable at the terminal itself or in VS Code. Claude Code saves a choice made there for later sessions.